`client.beta.files` is the TypeScript SDK namespace that moves files both ways for Claude Managed Agents (beta). Its `upload` method supplies inputs to mount in a session. Its `list` and `download` methods bring back whatever the agent wrote to `/mnt/session/outputs/`. A listing also holds the mounted inputs, so download only entries marked `downloadable`.

```typescript
import fs from "fs";

// Inbound, before the session is created
const file = await client.beta.files.upload({ file: fs.createReadStream("data.csv") });

// Outbound, after the agent has written its files
const files = await client.beta.files.list({
  scope_id: session.id,
  betas: ["managed-agents-2026-04-01"],
});
for (const f of files.data) {
  if (!f.downloadable) continue;
  const resp = await client.beta.files.download(f.id);
}
```